**The three-full-passes rule**

The three-full-passes rule sets how much evidence a measured latency-optimization search for a Claude API workload needs. Each chosen result and the baseline (the current setup) need three full passes over the eval, and the final re-run is one of them. A pass from the stage that removes each kept change once counts for every configuration it runs. Any result with fewer than three is reported as provisional. Other configurations may stay at one pass and are marked indicative.